**Timeout added, median unchanged**

A task timeout set above what healthy tasks need rarely moves p50 or p90 latency on the Claude API; it is judged on the worst case. To influence ordinary tasks along with the slowest ones, a developer can change what the model reads: say in the prompt that time matters, and show the elapsed time against any limit. These two prompt changes come with a documented measurement, but the numbers hold only for the placement that was measured and do not carry over to a different one. Run an eval as well, since hurrying can lower quality.